**We run Claude on exported spreadsheets and wonder where that leads. How does YMCA South Australia describe where it wants to take Claude from there?**

Devan Seamans, Head of Marketing and Technology at YMCA South Australia, addressed this in Anthropic's case study on the nonprofit. Describing the state of things at the time, Seamans said, "Claude is already proving what's possible with individual data exports." Seamans then set out the aim: "The future for us is about Claude becoming embedded infrastructure: a core part of how we operate, report, and serve our communities." The second statement describes an intended direction rather than a finished state. The case study also notes that the organization's FY27–30 strategy, in which Claude is formally embedded, includes a more integrated data foundation.